`environment_variable` is a kind of credential that Claude Managed Agents vaults can hold alongside MCP credentials. It serves non-MCP services: command-line tools, SDKs and direct API calls made by the agent. The real value is substituted at egress, meaning as the request leaves the sandbox where the agent's tools execute. Inside the sandbox only a placeholder is visible. One condition limits that guarantee: if a service sends the secret back, the sandbox can then see it.